Someone who wants to add Google Compute Engine tooling to Claude can look in the Claude marketplace, where an MCP server for that service is offered as a plugin. The plugin goes by the same name as the service, Google Compute Engine. Its page address is claude.com/marketplace/plugins/google-compute-engine, and the page offers an "Add to Claude" link.